**As a finance lead, I want numbers. What financial result has Canto reported from its agent rollout?**

Canto reported adding 5 points of cash EBITDA (earnings before interest, taxes, depreciation, and amortization) in 2026. CEO Wain Kellum gave the figure in Anthropic's "Voice of the CEO" interview and said the digital asset management company was still midstream in its move to an agentic operating model built on Claude agents. He expected to add meaningfully more the following year while continuing to grow the top line; that part was a forecast, not a result. On how the evidence appears, Kellum said it "shows up in the work first, then in the numbers."